In a recipe-planning tool, the backend posts the cook's question and opens the stream a moment later. The reply then lands as one block, with no live typing, although live text was requested.

Timing can explain this. In Claude Managed Agents (beta), live text comes from event deltas, which are incremental previews of a reply. A connection opened after a model request has started gets no deltas for that in-flight event. The complete buffered `agent.message` still comes through. Opening the stream first and sending afterward avoids the gap, as in this Python SDK code:

```python
with client.beta.sessions.events.stream(
    session.id, event_deltas=["agent.message"]
) as stream:
    client.beta.sessions.events.send(
        session.id,
        events=[
            {
                "type": "user.message",
                "content": [{"type": "text", "text": "Plan three dinners."}],
            },
        ],
    )
    for event in stream:
        print(event.type)
        if event.type == "session.status_idle":
            break
```

Here the connection already exists when the model begins its request.